# `/deal-tracker` compared with the other Investment Banking plugin commands

The Investment Banking plugin in Anthropic's anthropics/financial-services repository on GitHub lists seven commands. Six of them name one subject in brackets. Four take a company: `/one-pager [company]` produces a one-page strip profile for pitch books, `/cim [company]` drafts a Confidential Information Memorandum, `/teaser [company]` writes an anonymous one-page company teaser, and `/buyer-list [company]` covers the strategic and financial buyer universe. Two take a deal: `/merger-model [deal]` is for accretion/dilution M&A analysis, and `/process-letter [deal]` is for bid instructions and process correspondence.

The seventh, `/deal-tracker`, is listed with nothing after it. Its subject is the live deal pipeline, and its work runs across live deals. The whole command is defined in `plugins/vertical-plugins/investment-banking/commands/deal-tracker.md`:

```markdown
---
description: Track and review live deal pipeline
argument-hint: ""
---

Load the `deal-tracker` skill to review deal status, update milestones, and manage action items across live deals.
```

The front matter, the block between the two `---` lines, holds the description and an empty `argument-hint`. Below it sits a single instruction that hands the work to the `deal-tracker` skill: Claude is told to load that skill, then check where deals stand, bring milestones up to date and handle action items.

A banker who needs bid instructions for one transaction would therefore use `/process-letter [deal]`, while one who wants to see the status, milestones and action items of the live deals together would run `/deal-tracker`.